**Does "proceed without asking" give the agent a blank check?**

*I'd like to stop Claude Fable 5 from asking "Shall I…?" in a background pipeline, but I'm nervous it'll take that as permission for anything.*

The suggested system reminder for autonomous pipelines is narrower than that. It begins:

```text
You are operating autonomously. The user is not watching in real time and cannot answer questions mid-task, so asking "Want me to…?" or "Shall I…?" will block the work. For reversible actions that follow from the original request, proceed without asking.
```

Two conditions limit the permission: the action has to be reversible, and it has to follow from what was originally requested. The opening sentences give Claude Fable 5 the reason, which is that a question nobody can answer stalls the run. The reminder addresses a rare behavior, in which the model pauses for permission deep into a long session.